**Q: Where does the number 21,333 come from? A teammate says `max_tokens` above that breaks non-streaming calls in the Anthropic TypeScript SDK.**

Your teammate is describing a check that runs inside the SDK before anything goes over the network. For a non-streaming Messages request, the TypeScript SDK reads `max_tokens` and estimates how long the request could take. Any value greater than 21,333 pushes that estimate past 10 minutes. At that point the SDK throws an `AnthropicError` and never sends the request to the Claude API.

A value of exactly 21,333 passes, while 21,334 is refused. Note that `AnthropicError` is the parent class of `APIError`, so a check for `APIError` alone won't match this error. Streaming the response avoids it, as does lowering `max_tokens` or setting a `timeout`.